**Viewing and revising a finished portfolio page**

After requesting a portfolio, a person receives a whole page that any browser can display, with career details, project showcase areas and styling that follows their stated taste. If the palette seems off, a project belongs higher up or a paragraph needs rewording, a message to Claude describing the change is enough. What Claude produces in this exchange is an HTML artifact, a complete page built in HTML.